# Five mistaken beliefs about Sign in with Claude

Developers adding Sign in with Claude, currently a beta service, can arrive with assumptions that don't hold. Here are five, each with its correction.

**"Anthropic gives me the client assertion."** A client assertion is a short-lived JSON Web Token (JWT), and its issuer is your own identity provider. What you take from your app's settings is the audience: the JWT's `aud` claim must equal the **Expected audience** shown on the **Client authentication** tab.

**"Every app has to send an assertion."** The credential follows the client setup. Apps that use an assertion send `client_assertion` with `client_assertion_type` set to `urn:ietf:params:oauth:client-assertion-type:jwt-bearer`. An app holding a client secret replaces that pair with `client_secret`. A public client has no assertion, so it drops both fields and the function that reads the assertion file.

**"I have to loosen my `Strict` session cookie."** Only the cookie that ties `state`, `nonce`, and the code verifier to the browser needs `SameSite=Lax`, because it must be present on the redirect from `auth.claude.com`. Give those values a cookie of their own and the main session cookie remains `Strict`.

**"The authorization parameters always show up in the browser."** The standard redirect puts them in the URL's query string, but a pushed authorization request keeps those values out of the browser. The cost is one more request from your back end.

**"A refresh token is something to think about after sign-in."** An app that will need a new ID token later asks for the refresh token in Step 1, at the moment it sends the user to the authorization endpoint.